**Q: My Zoom Contact Center web project also touches login and cobrowsing. Does the Zoom plugin's web skill hand off to anything else for those, and is there a quick checklist somewhere?**

Yes on both counts. The `contact-center/web` skill in the partner-built Zoom plugin, in Anthropic's knowledge-work-plugins repository, chains to three other skills in the plugin. For in-client app APIs and auth flows it points to the `zoom-apps-sdk` skill. Identity and OAuth go to the `oauth` skill, and the cobrowse workflow goes to the `cobrowse-sdk` skill. As for the checklist, the skill lists `RUNBOOK.md` under operations and describes it as a 5-minute preflight and debugging checklist.